**Thinking tokens on Claude Opus 5.6: limit, billing and control**

Thinking tokens are the tokens Claude Opus 5.6 spends on thinking during a Messages API request. They use up part of `max_tokens`, and they are billed as output tokens. Both points hold even when the thinking text isn't returned in the response. Lowering the effort level is how to spend fewer of them:

```python
output_config={"effort": "low"},
```